**When Zoom disables a webhook**

Six consecutive failed checks are what get a Zoom webhook disabled, and two emails arrive before that point. The first email notification comes at the 2nd failure and the second comes at the 4th. These counts belong to Zoom's webhook revalidation, which automatically retests each endpoint on a 72-hour cycle. The schedule is described in the Express.js webhook server example of the partner-built Zoom plugin's rest-api skill, published in the anthropics/knowledge-work-plugins repository on GitHub.